While reading the verification results for a modernized school timetable program, a team lead learns that two test files have disappeared and another was altered. She half expects the assistant to restore the originals, and wonders whether she should wait for that.

She should not wait. The `modernize-verify` command of the Code Modernization plugin for Claude Code, which independently re-checks that modernized code behaves like the legacy code, tells Claude: "Removed or changed test files are a person's review, never yours to undo." Claude therefore leaves the files as they stand, and the review falls to the team lead or a colleague. The rule matches other limits in the same command, under which Claude never hand-edits the built code, the tests, an output or a result to improve a verdict, and never ticks or approves anything a person owns.